# Research Platforms in Meeting Preparation

Among the inputs to the `/pre-meeting` skill in Anthropic's Claude for Financial Advisors plugin is a research platform, for example Capital Group. It holds an asset manager's published research, which the skill reads for a topic and never for the household. Only the `claude-for-financial-advisors:research-read` subagent reads it. The main agent does not, and neither does a `source-extract`. The subagent writes each topic's findings, citations and links, and Claude places what it returns.

A topic is a market, economic, sector, portfolio-construction or planning subject that the meeting will turn on. Up to three are searched per run without asking. Those the advisor named come first. Any room left goes to subjects that meeting notes, CRM notes or correspondence name as something the meeting will turn on, never to one worked out from a figure. Topics past the third are offered in the closing chat message, and with no topic the platform is not read.

The dispatch to the subagent contains the platform's name, every tool name found for it exactly as written, and any content type, collection, author or period that the advisor asked for. Each topic travels as a plain subject, with no household or account name, holding, balance, age or other client detail. Where several connections exist, such as production and sandbox, Claude hands over one connection's tools: the one the advisor names, otherwise the first found. It says in chat which.

An unconnected platform appears nowhere in the document. A topic the advisor named still becomes a talking point, written from the household's own sources and the advisor's question, and Claude says once in chat that a research platform such as Capital Group's would be read here and none is connected. If the advisor has already said they don't have it, Claude doesn't raise it.